**Do I have to choose between careful reasoning and a limit on total work? I want `claude-opus-5-6` thorough on each step, but bounded overall.**

You can have both, because the Claude API has a separate control for each. The `effort` parameter governs how thoroughly Claude reasons about each step. A task budget (beta, header `task-budgets-2026-03-13`) is an advisory token allowance that caps the total work across an agentic loop. The two are complementary and sit side by side in `output_config`, as in this Python SDK argument:

```python
output_config={
    "effort": "high",
    "task_budget": {"type": "tokens", "total": 64000},
}
```

Here `"high"` addresses per-step depth, while the 64,000 tokens cover the loop's thinking, tool calls, tool results and output together.